**Ticket breakdown: preparing a cluster for an MCP tunnel Helm install**

*Epic:* let Claude reach internal MCP servers through an MCP tunnel on Claude Platform, deployed with Anthropic's Helm chart.

**Ticket 0: Access.** MCP tunnels on Claude Platform are in research preview. Submit the request at claude.com/form/mcp-tunnels. MCP tunnels in Claude Enterprise are documented separately.

**Ticket 1: Authentication to the Tunnels API.** Choose one path.
- *Programmatic access (recommended).* Create a Workload Identity Federation rule scoped to `workspace:manage_tunnels`. The chart's setup component then fetches the tunnel token, generates a CA and server certificate, registers the CA with Anthropic and keeps everything in a Secret.
- *Manual.* An engineer gets the token from the Claude Console, generates the CA and server certificate, registers the CA in the Console and supplies the credentials to the cluster as Secrets.

**Ticket 2: The tunnel.** This depends on Ticket 1. With programmatic access, the setup hook creates a tunnel when no ID is supplied, so the ticket can close unless an existing tunnel is wanted. On the manual path it is mandatory: create the tunnel in the Console and record its ID (`tnl_...`), token and tunnel domain.

**Ticket 3: Cluster and tools.** Confirm that `helm` and `kubectl` can deploy to the cluster. The manual path adds `openssl` 1.1.1 or later.

**Ticket 4: Egress.** Allow outbound connections to `api.anthropic.com` on 443 TCP and to the tunnel edge on 7844, over both TCP and UDP.

**Ticket 5: Upstream servers.** At least one MCP server must be running and reachable from the cluster at the address that will be listed under `gateway.config.routes`.